**Q: I've never built an MCP server that people reach over the network. Does Anthropic publish starter code I can copy?**

Yes. The mcp-server-dev plugin in the anthropics/claude-plugins-official GitHub repository includes a skill called `build-mcp-server`, and one of that skill's reference files is `remote-http-scaffold.md`. It contains minimal working remote MCP servers that use the streamable-HTTP transport, written in the two frameworks it recommends: the TypeScript SDK (`@modelcontextprotocol/sdk`) and FastMCP 3.x for Python. The file's advice is "Start here, then add tools." Each starter server is named `my-service` and has two example tools, `search_items` and `get_item`. Remote streamable-HTTP is the skill's default recommendation for anything that wraps a cloud API, so that kind of project is a typical fit for these starters.